Two teammates at a small agency hit different errors on the same day. One put a tunnel in front of their agent server and gets a 421. The other tried calling it from a web page and gets a 403.

Their server is the HTTP mode of the TypeScript MCP server for Claude Managed Agents (anthropics/claude-quickstarts, `managed-agents/mcp-server-typescript`). HTTP 421 means the `Host` header isn't in `ALLOWED_HOSTS`; the fix is to add the tunnel or deploy hostname, with the port if the client sends one. HTTP 403 means the request carried an `Origin` header that isn't in `ALLOWED_ORIGINS`, so a browser is calling rather than an MCP client. Server-to-server MCP clients send no `Origin`. Together the two checks close DNS rebinding against a server running on a laptop.